Leaving your desk does not have to mean stopping a Claude Code session, since a session is not bound to the one surface where it began. You can carry on with local work using a phone, or using any browser you have available. The Claude Code feature that makes it possible to continue from those devices is named Remote Control.